After deciding to adopt a newer Claude model, a team often wants its prompts retuned and wants a score that shows whether the retuning works. Edits suggested in that setting have to respect what breaks on the new model and how its behavior has shifted. This use case is a model migration, and `/claude-api hillclimb`, the flow for iterating on an app against a fixed eval, supports it on the condition that proposed changes take both factors into account.